A restaurant group's first in-house attorney has no templates to share, since practices have lived in people's heads. She wants to know what to have ready for setup.

When nothing is uploaded, the cold-start interview of the employment-legal plugin in Anthropic's claude-for-legal repository asks about the practices directly. On hiring, it asks when legal sees an offer: every offer, only exec offers, only those with restrictive covenants, or never. It also asks what is in the standard offer letter.

On termination, there are three questions. When does legal see one: every termination, performance only, or RIFs (reductions in force) only? What is the standard severance: formula, discretionary, or none? Is a release required always, or only above some severance amount? Her answers become the review triggers that shared templates would otherwise have supplied.